A data-cleaning SaaS wants to cover small previews as a free perk while customers pay for full runs from their own Claude organization. The team assumed this would need two separate integrations.

Linked billing, in beta on the Claude API, handles the split within one, because each request picks its payer. The app's operator service account, a non-human account in the team's Claude organization, names the linked customer's user profile in the `anthropic-user-profile-id` header. A full run charges the customer with this body field:

```json
{"billing_policy": {"bill_to": "user_profile"}}
```

A preview is paid by the team, either by omitting `billing_policy` or by sending:

```json
{"billing_policy": {"bill_to": "self"}}
```

Any request that includes `billing_policy` needs the beta header `user-profiles-billing-2026-10-01`. The same customer's usage can thus be divided between the two bills.